Unsorted entries, duplicates, descriptions outside their bounds, non-https sources, a missing SHA pin, a mismatched filename, a direct edit, a vendored path that does not exist and shell metacharacters are the nine kinds of problem that hardening rules I1 through I9 look for in a Claude plugin marketplace. They are checked across the whole marketplace, not only the changed part, by step 11 (invariants) of `validate-plugins`, the composite action in the GitHub repository anthropics/claude-plugins-community.